Twenty turns is the cadence at which Anthropic's computer use reference implementation appends a one-line hint about the advisor tool, the beta feature through which an executor model consults a higher-intelligence model. Anthropic's reasoning, given on May 13, 2026 for the Claude 4.6 family and Opus 4.7, is that an executor that has not called the advisor in many turns can forget it exists. Once a session passes roughly 20 turns with no advisor call, a short note says the advisor can help with planning or course correction. This experimental nudge is called the advisor reminder.